With `mcpWriteToolsAlwaysAllowEnabled` off in Claude Desktop on 3P (third-party deployments), the approvals that people have saved for MCP tools not marked read-only stop applying. Two things survive the change: people can still allow such a tool for one task, and scheduled tasks keep their approvals. The key does nothing at all while `mcpPersistentAlwaysAllowEnabled`, the broader key for persistent "Always allow" approvals, is off.